**Port 443 for Cowork cloud session events**

Port 443 is where the OpenTelemetry collector should be available for Cowork sessions that run in the cloud. It is the port that an `https://` URL uses when it names none. If the **OTLP endpoint** URL in Cowork monitoring (Team and Enterprise plans) names another port, such as `:4318`, events from cloud sessions can fail to arrive. For a collector on another port, put a load balancer or reverse proxy that listens on 443 in front of it and enter that URL as the endpoint.